Whether a customer hears from Anthropic after a platform ends their link depends on how the platform did it. Unlinking from the platform's back end usually triggers an email. Doing it by hand in the Claude Console sends nothing, which leaves the notice to the platform. For programmatic work on the linked billing beta's customer profiles, meaning creating, listing, and updating them, there is the User Profiles API. The manual route is open to an Admin of the platform's organization on the User profiles page.